**Q: Some days Claude Sonnet 5.5 seems timid and some days it overreaches. Is that random, or can I control how much it takes on by itself?**

It follows a pattern, and you can steer it. The model's initiative depends on the request and on the effort level, which is the main control for how much it thinks. At lower effort, Claude Sonnet 5.5 sometimes checks in with the user before a coding task is done. At higher effort, or when the request is open-ended, it can go beyond what you asked for.

You have two levers. One is the effort level itself. The other is your system prompt, where you can tell the model when to keep working, when to stop and report, and what it shouldn't add unasked.